**How often can a self-hosted worker sync memory?**

*My Managed Agents sessions share a memory store and see old data for too long. Can I sync every second?*

One second is below the floor: the minimum is 5 seconds, and the default is 15. In Claude Managed Agents (beta), the `EnvironmentWorker` option involved sets the shortest gap between two syncs while a session runs. Ten seconds looks like this in each SDK:

| SDK | Option | Value |
| --- | --- | --- |
| Python | `memory_sync_interval` | `10` |
| TypeScript | `memorySyncIntervalMs` | `10_000` |
| Go | `MemorySyncInterval` | `10 * time.Second` |

Lowering the interval shrinks the window in which another session reads stale memories. The price is more requests to the memory store.